`GetMeetingChatController()` gives a Zoom Meeting SDK Linux bot access to in-meeting chat, which, according to the Zoom plugin's Meeting SDK Linux guide, only some SDK versions support. For that reason the guide's AI Meeting Assistant makes two checks before posting an insight: the returned controller must be non-null, and `CanSendChat()` must return true. `SendChatTo(...)` runs only when both pass.

```cpp
auto* chat_ctrl = meeting_service->GetMeetingChatController();
if (chat_ctrl) {
    // Check if available
    if (chat_ctrl->CanSendChat()) {
        chat_ctrl->SendChatTo("AI detected action item: ...");
    }
}
```